The report from a measured latency search on a Claude API workload uses the standard hand-back skeleton for latency-optimization work, named "What to hand back". Under its results it places a plot or a table of every configuration, where a configuration is one combination of model, effort and thinking. For the account of what was tried, it uses the options table, which gives one row to each lever looked at.